**Q: I'm just getting started with bookkeeping software, and a friend told me the stub plugin for Claude has a tool for setting up a bank account, not only a regular account. Did she get that right?**

She did. The stub accounting plugin's listing in the Claude marketplace names `create_bank_account` and `create_account` as two separate tools. They belong to a group of six listed tools whose names begin with `create_`: `create_account`, `create_asset`, `create_bank_account`, `create_folder`, `create_income_expenses_bulk` and `create_tag`. Going by those names, the creation tools cover accounts, assets, bank accounts, folders, tags, and income and expenses. Of the six, `create_income_expenses_bulk` is the one with "bulk" in its name.